Output from a Claude for Financial Services Skill (research preview, waitlist access) is a first draft, to be checked the way a new analyst's work would be. For a comps analysis, that means tracing two or three valuation multiples back to the underlying fundamentals and reading the peer selection rationale against the peers you would have chosen. Swapping out a peer or setting an assumption differently is normal. If something doesn't tie out, point it out and ask Claude to revise.